Rooftop layouts from a solar installer's planning assistant are usually simple, but the engineer behind it would like Claude to have somewhere to turn for advice on awkward roofs. He searches the types imported by `using Anthropic.Models.Messages;` and wonders whether he is looking in the right place.

The Claude API feature in question is the advisor tool, and in the C# SDK its class is `BetaAdvisorTool20260301`. It is a beta feature, so it is used on the `client.Beta.Messages.*` endpoint, whose types come from a different namespace:

```csharp
using Anthropic;
using Anthropic.Models.Beta.Messages;
```

That namespace holds the `BetaTool*` classes along with its own `MessageCreateParams`. The engineer's current code builds the non-beta class of the same name for `client.Messages.*`, so the request carrying `BetaAdvisorTool20260301` has to be built with the beta `MessageCreateParams` and sent with `client.Beta.Messages.Create`.